**Q: 403 on Google Cloud, 400 on the Claude API, both only with Claude Opus 5.6. One cause or two?**

They can share a cause: data retention. Claude Opus 5.6 requires 30-day data retention unless your organization is eligible to use the model with zero data retention (ZDR). A request that doesn't meet the requirement fails differently by platform:

- **Claude API:** the request returns a 400 error.
- **Claude Models on Google Cloud (Google managed):** the request returns a 403 error until you turn on data sharing.

Claude Opus 5.5 has no such requirement, so it wouldn't fail for this reason. Anyone on Legacy ZDR or on a cloud platform should check whether retention needs to be turned on before switching to Claude Opus 5.6.